A treasury analyst new to Claude Code notices that one wallet shows a negative balance in TRES Finance and that some transactions have no fiat value. She is unsure what to type to get relevant help.

Plain wording is enough, because the tres-cost-basis skill in the TRES Finance plugin is meant to trigger on exactly these topics. Its description lists cost basis, gains and losses (realized or unrealized), COGS, inventory lots, tax lots, cost basis strategy, reevaluation, impairment, fiat value override, spec-ID rules, and financial issues such as negative balance or missing fiat. It also covers anything related to how the user's crypto assets are costed.

Example trigger phrases include "calculate cost basis", "what is my cost basis strategy", "show me financial issues", "create a reevaluation", "run cost basis" and "change strategy to LIFO". For her problem, "show me financial issues" is the closest match.